**Q: Are there any concrete numbers on how much faster and cheaper a really long prompt gets with Claude's prompt caching? Something around the size of a book?**

Anthropic's prompt caching announcement, "Prompt caching with Claude," reported a "chat with a book" case that used a 100,000-token cached prompt. Latency was measured as time to first token, meaning the wait before the response begins. Without caching it was 11.5s, and with caching it was 2.4s, a drop of 79%. Cost fell by 90%. Of the three use cases in Anthropic's table, this one showed the largest percentage reductions in both latency and cost. Prompt caching works by caching frequently used context, here the book, between API calls.